**Is there a way to have Claude check its own code for security holes before it hands it over? I heard Semgrep made something for that.**

You heard correctly. Semgrep, a cybersecurity company that is also a Claude customer, developed an open-source tool built on the Model Context Protocol (MCP). With it, an AI assistant such as Claude can scan the code it has just generated for vulnerabilities before delivering that code. The tool came out of Semgrep's vision of a future in which AI both writes software and secures it. Semgrep co-founder Drew Dennison described the need this way: "We need security tools embedded directly in the AI's generation process, plus verification systems to audit code in the chain of thought."